A wholesale bakery's ordering agent runs on `claude-opus-5` with strict mode applied to its tools. The catalog has grown, and the developer wants most tools to stay hidden until Claude needs them. He hesitates, suspecting that each newly revealed tool would force the API to rebuild the grammar behind strict mode.

On Claude 5.5 and earlier models, that rebuild doesn't happen. The strict mode grammar on those models is built from the full list of tools, so pairing `defer_loading` with strict mode doesn't make the Claude API recompile it. The full list is in every request anyway, since deferred definitions must still be sent in `tools`.

He can add the tool search tool, for example `tool_search_tool_bm25_20251119`, and set `"defer_loading": true` on the rarely used tools. Tool search needs a Claude 4.5 or later model, and the no-recompile statement is limited to Claude 5.5 and earlier models.